**Q: I'm fairly new to all this, but I'd heard that Datadog ended up with a mess on its hands because its AI coding sessions kept generating little helper tools that nobody could maintain. Is that roughly what happened?**

Yes, that matches how the description of Datadog's Code with Claude session puts it. As AI coding sessions at Datadog grew more ambitious, they produced reusable tools for three kinds of work: verification, debugging and orchestration. Those tools, the description says, "sprawled into unmaintainable one-offs." The session presents Temper, a constrained framework that Datadog built, as the alternative to that sprawl.